**Q: I assume the Sentry triage Managed Agents quickstart drops my Sentry token into the sandbox so the agent can call the API. Is that how it works?**

No. In the Sentry triage quickstart from anthropics/claude-quickstarts, the sandbox never holds a token, and the model never sees one. Sentry authentication is a refreshable `mcp_oauth` credential kept in a Managed Agents vault and keyed to `https://mcp.sentry.dev/mcp`, the address of Sentry's hosted MCP server. Anthropic attaches the credential to the agent's connection to that server and refreshes it with the stored refresh token. The agent reaches Sentry through MCP tools over that authenticated connection.